**Default effort is still `high` on Claude Fable 5.2, so our old benchmark numbers should hold. Can we skip re-testing?**

Don't skip it. The default did carry over from Claude Fable 5.1, but behavior at a given level can differ. In Anthropic's testing, for instance, prompt lines asking for less thinking didn't stop Claude Fable 5.2 from thinking at `medium` effort and above. Prices changed too.

Repeat your effort sweep, meaning a comparison of effort levels, on your own evals with Claude Fable 5.2. Then record fresh baselines for cost and latency.

Your instructions need attention as well. Review the system prompts, skills, and other instructions written for earlier models before you reuse them with Claude Fable 5.2.